**Turning a session ID into a sandbox name on Kubernetes**

You have a session ID and need the name of its sandbox in order to stop it. For self-hosted Claude Managed Agents, query the `cma` namespace, and pick the resource and JSONPath by cluster type. Outside GKE:

```bash
SANDBOX=$(kubectl -n cma get sandboxclaims \
  -l anthropic.com/session-id=sesn_local_011CZkZAtmR3yMPDzynEDxu7 \
  -o jsonpath='{.items[*].status.sandbox.name}')
```

On GKE:

```bash
SANDBOX=$(kubectl -n cma get sandboxes \
  -l anthropic.com/session-id=sesn_local_011CZkZAtmR3yMPDzynEDxu7 \
  -o jsonpath='{.items[*].metadata.name}')
```

The piece shared by both queries is the label `anthropic.com/session-id`, set to your session's ID.